A gate script that receives the model's command as an argument and reads it is allowed through in Claude Code, because arguments after a script's file are regarded as data for that script. The allowance has exclusions. Once dots and doubled slashes are removed, a path beginning `/dev/` or ending in `stdin` or `fd/<number>` is no script file, nor is the item after an interpreter whose argv entry contains a line break. The rule comes from the sec-default mod, which checks processes from a person's mods against model calls not yet allowed.